**Q: Commands for load-testing an MCP tool against a previous run, failing at 10% worse?**

**A:** With the MCP Inspector CLI it takes two runs. First, save a summary as JSON to serve as the baseline:

```bash
mcp-inspector --cli <server> --method tools/call --tool-name search \
  --tool-arg query=mcp --load --load-duration 30 --format json > baseline.json
```

On each change, repeat the same run and add the two comparison flags:

```bash
mcp-inspector --cli <server> --method tools/call --tool-name search \
  --tool-arg query=mcp --load --load-duration 30 \
  --load-baseline baseline.json --load-max-regression 10%
```

`--load-baseline` names the saved summary, and `--load-max-regression 10%` fails the run if anything is more than 10% worse than it. Keep the tool, the duration and the other load settings identical in both commands, since runs of different shapes are refused instead of compared.